A newsletter company has an agent that assembles weekly digests on a Linux server. The developer launched the process that runs the agent's commands from whatever folder he happened to be in, and now the agent is working in his home directory.

He is running the `ant` CLI worker for self-hosted sandboxes, a beta Claude Managed Agents feature that executes tool calls on your own host. Without the `--workdir` flag, the worker takes the current directory as its working directory. On Linux, use `/workspace`, the location where Anthropic's cloud sandboxes keep skills and repositories. Create the directory first, then start the worker:

```bash
sudo mkdir -p /workspace && sudo chown "$USER" /workspace
ant beta:worker poll --workdir /workspace
```

The worker reads `ANTHROPIC_ENVIRONMENT_KEY` and `ANTHROPIC_ENVIRONMENT_ID`, which must be exported on the host. It is always on, polling the environment's queue until you stop it.